For one stubborn physics bug, a game developer wants Claude Code to work harder, but he doesn't want that choice to follow him into tomorrow's routine sessions.

Claude Code 2.1.257 added the `s` key in `/effort`, the command that sets the effort level. Pressing `s` changes effort for the current session only, matching how `/model` works. He runs `/effort`, picks a level with `s`, and later sessions are unaffected.

The same release made two related changes to a new model's default-effort hold, during which the model is held at its default effort. The `--effort` flag now lifts that hold for that session only rather than permanently. Also, an effort picked on claude.ai for a Remote Control session now applies during the hold.